**Q: I use Claude Code for most of my coding these days. Will the MCP project reject my pull request if I used it?**

Using it is fine. The Model Context Protocol (MCP) project's AI Contribution Policy welcomes and encourages AI tools, and notes that many valuable contributions have benefited from AI help with code generation, bug fixes and feature evolution. The condition is disclosure. Any kind of AI assistance, including agents such as Claude Code or Codex, has to be declared when you contribute. The exception is trivial changes: fixing spacing or correcting a typo needs no disclosure. Beyond edits of that kind, say in your contribution that AI was involved and how much it did.